**What is `enableWeakerNestedSandbox` for?**

A teammate's Python Agent SDK config has this key set, and the word "weaker" caught my eye during review. Is it on by default, and why would anyone turn it on?

**Answer:** It is off by default. `enableWeakerNestedSandbox` is a boolean key of `SandboxSettings`, the dict that configures command sandboxing in the Python Agent SDK, and its default value is `False`. Setting it to `True` enables a weaker nested sandbox, and its purpose is compatibility. Your teammate's settings probably look like this:

```python
from claude_agent_sdk import ClaudeAgentOptions

options = ClaudeAgentOptions(
    sandbox={
        "enabled": True,
        "enableWeakerNestedSandbox": True,
    }
)
```

Removing the key returns it to `False`. Sandbox mode itself is controlled by the separate `enabled` key, which also defaults to `False`.